A person who hears a one-word account of how an AI produces its answers may picture something simple. The real mechanism is much more complex than that picture: an AI writes one word at a time, yet its thinking does not proceed word by word. The one-word account is prediction, which correctly describes how AI models like Claude work in general while understating the complexity involved.